An open-source maintainer pasted the output of a folder listing into her project's instructions for Claude and assumed the structure was now explained. Under the Architecture Clarity criterion of the claude-md-improver skill, a basic directory listing alone earns 10 of 20 points. The full 20 goes to a clear codebase map in CLAUDE.md, where key directories are explained, relationships between modules are documented, entry points are identified, and data flow is described where it is relevant. A good overview with minor gaps scores 15, vague or incomplete information scores 5, and no architecture information scores 0. She should write what each important folder holds, how modules depend on each other, and where execution starts. The skill belongs to the CLAUDE.md Management plugin in `anthropics/claude-plugins-official`.